### Design team's channel got the green light. What do I actually do?

*Short version please, C# shop.*

Two steps, back to back, using the Claude Tag API (beta, Claude Enterprise organizations only):

1. Set up the Slack channel with `enabled` set to `true`. In the C# SDK the name is `Enabled`, and Go spells it the same way.
2. Immediately attach every Bundle that the channel needs. A Bundle is a named set of access, and attaching it right after setup means Claude's first session in that channel has its tools.

Don't leave a gap between the two. If the design channel was already set up, step 1 keeps its other settings in place.